Someone writes from an unfamiliar email address asking for a copy of everything a company stores about a named customer. The privacy analyst handling it is torn between sending the data straight away and demanding a stack of documents first. Anthropic's Legal Productivity Plugin addresses this in its compliance-check skill, where verifying identity is the third step of intake for a data subject request, a request from a person about their own personal data. The skill says to confirm that the requester is who they claim to be, using reasonable verification measures proportionate to the sensitivity of the data. It adds a limit: do not require excessive documentation. For the analyst, that means checking identity before anything is sent and sizing the check to how sensitive the data is. The skill does not provide legal advice.